**Q: Designer here. How does Claude Design fit in at Mid-Ohio Food Collective if they already have UI partners working in Figma?**

The Figma work is one of the inputs. According to Anthropic's case study, the Food Collective's team uses Claude Design to combine its UI partners' Figma designs with requirements gathered in customer interviews. It is turning the result into a single design system for every application in FreshTrak, its software platform for pantries and food banks. Mark Mollenkopf, Director of Software Engineering, said: "We're now building our own design system and modern UI for all of our applications using Claude's support. Converting Figma to a design system has enabled us to accelerate what we're doing on our new application."